The scope of Delete project in the Compliance API is wide for a project in the new projects experience, the kind marked `is_coordinated: true`. The project goes together with its remote sessions, its attachments, and the memory that Claude keeps for it. A session that is running stops. After a successful call, the API stops returning the deleted items to the Claude Enterprise organization, and the stored content is then erased. Some content can still remain, such as artifacts that the sessions published.